# Worked Example: Proposing a Commands Section for CLAUDE.md

In this example from the update guidelines of the claude-md-improver skill (in Anthropic's CLAUDE.md Management plugin), a project's CLAUDE.md memory file does not document its build commands. The guidelines count discovered commands and workflows as worth recording, each with a short note on what it does, since this saves future sessions from discovering them again. A suggested change is presented in three steps.

**Step 1: identify the file.** The proposal states the file and where the new text goes.

```
File: ./CLAUDE.md
Section: Commands (new section after ## Architecture)
```

**Step 2: show the change.** A diff marks each added line with `+`.

```diff
 ## Architecture
 ...

+## Commands
+
+| Command | Purpose |
+|---|---|
+| `npm run dev` | Dev server with HMR |
+| `npm run build` | Production build |
+| `npm test` | Run test suite |
```

**Step 3: explain why.** A short note gives the benefit.

> **Why this helps:** The build commands weren't documented, causing confusion about how to run the project. This saves future sessions from needing to inspect `package.json`.

Before the update is finalized, Claude runs it through the skill's validation checklist. For this change, that means confirming that the three commands are tested and work and that file paths are accurate. Claude also verifies that each addition is project-specific, that no generic advice or obvious information is included, that a new Claude session would find it helpful, and that no more concise wording is available.